Last winter a tutoring marketplace replaced the token for Claude's private link to its session calendar. Now the link is being retired, and the developer isn't sure that the stock cleanup command still names the right Kubernetes Secrets.

It may not: for a Helm-installed Claude Enterprise MCP tunnel, a Secret's name changes when a connect token or your own certificate authority (CA) is replaced. The developer lists what exists with `kubectl -n mcp-tunnel get secrets` and looks for these:

| Secret | Contents |
| --- | --- |
| `mcp-tunnel` | CA and server certificate, stored by setup |
| `tunnel-connect` | Connect token |
| `tunnel-setup` | Setup token |
| `tunnel-ca` | Your own CA |
| `tunnel-tls` | Your own server certificate |

The command below then gets edited to name each Secret found, under its current name:

```bash
kubectl -n mcp-tunnel delete secret mcp-tunnel tunnel-connect
```